Estimating the cost of a very long generated manual starts with the model's standard prices cut in half. That reduction comes from running the job asynchronously through the Message Batches API, and it covers all token types: output, input and special tokens alike. Using the extended output beta (header `output-300k-2026-03-24`) to request up to 300,000 tokens from Claude Opus 5.5 changes nothing in the calculation, since standard batch pricing still applies.